**Domain or feature structure for Skill directories**

Domain or feature structure groups an Agent Skill's files by subject so that Claude can discover them.

- Good: `reference/finance.md`, `reference/sales.md`
- Bad: `docs/file1.md`, `docs/file2.md`

Setting up the folders is half of the author's job. The other half is verification: send real requests to Claude with the Skill available and confirm that it can navigate the directory structure.